An estimator at a construction firm was told that her bid comparison had crashed, yet the answer arrived minutes later. The app had declared the job dead when a supplier-pricing connection dropped.

In Claude Managed Agents (beta), the job was a workflow run, an agent-written program whose agents work in separate session threads. When something the session depends on fails, such as the model, an MCP server, credentials, or billing, the failing thread's stream gets a `session.error`. That event doesn't end the run by itself. The run ends with `program_error` if two things happen: the failure makes one of the run's threads fail, and the workflow lets that end the run.

The fix is to record the `session.error` and keep tracking until `workflow_run.status_ended` arrives. A `completed` result can still hide failed work, which shows up in each thread's events.